Reviewing sample payloads, a developer at a ski resort operator sees an always-empty object in the calls Anthropic makes to her Claude screening service. She can't decide whether to require it, assert that it is empty, or plan rules around it.

None of those is right. In an Inference hooks prompt frame, which Anthropic sends to a Claude Enterprise organization's AI security server, `metadata` is a reserved extension map from string keys to string values. Today it is sent empty, as `"metadata": {}`. Her server should require nothing from it and keep working in three cases: the field is missing, the field is present, or it holds keys she has never seen.

A tolerant read in Python covers all three:

```python
metadata = frame.get("metadata", {})
```

Her allow or deny logic should not depend on any key in that map.